**Q: In Common Room's manager-report skill, how do I see which plays my team worked, and can I group adoption by rep?**

Plays are segments in these queries. The manager-report skill in the partner-built Common Room plugin runs `records` by `["segment"]` with `repMetrics: ["recordsActioned"]`, sorted descending with limit 10. It then breaks out the top 3 by rep, using `records` by `["segment","rep"]` with `segmentIds`. A null segment means work done outside any play.

Adoption can't be grouped by rep. It answers "how many of my reps use it" with `repsActive` (reps with any action or page view) and `repCount` (reps covered), using `groupBy: []` per team. To check a single rep, Claude queries with `memberIds`.